A database administrator at a university has a family wedding on a weekend when she suspects she is carrying the pager. She needs to confirm her shift, find someone suitable to take it, and leave that person a useful summary.

The on-call skill in the Rootly plugin for Claude handles all three steps. It looks up Rootly on-call coverage and personal shifts, which answers whether the weekend is hers. It recommends coverage changes using four factors: schedule, workload, expertise, and explicit availability. For her, that means a suggested replacement reflects who knows the systems, who is already busy, and who has stated that they are available. The skill also prepares shift handoffs for the person taking over. The plugin's `/cover` slash command is an alias for on-call.